# Self-test: extending Claude Code with skills, MCP servers and Chrome

Answer each question about the July 2026 Claude Code releases, then compare with the key.

**Questions**

1. A user on version 2.1.199 enters `/skill-a /skill-b do XYZ`. Which skills load?
2. What is the most leading skills that one stacked invocation could load in that version?
3. An MCP (Model Context Protocol) server config contains only the entry below. What did Claude Code 2.1.202 suggest adding?

```json
{ "url": "https://example.com/mcp" }
```

4. What error text did earlier versions show for that config?
5. Which Claude Code version announced general availability of Claude in Chrome, and on what date?

**Answer key**

1. Both skills load. Version 2.1.199 (July 2, 2026) changed stacked slash-skill invocations to load all leading skills. Before that release only `/skill-a`, the first one, would have loaded.
2. The limit was 5 skills.
3. It suggested `"type": "http"`. Version 2.1.202 (July 6, 2026) improved the message for a server config that had `url` but no `type`. The corrected entry reads:

```json
{ "type": "http", "url": "https://example.com/mcp" }
```

4. They showed "command: expected string", a misleading message because the missing field was `type`.
5. Claude in Chrome became generally available with Claude Code 2.1.198, released on July 1, 2026.